# Troubleshooting: Claude Tag's Amplitude sign-in connector

These entries apply when an admin connects Claude Tag to Amplitude with **Sign in to Amplitude as Claude**, the route in which Claude uses Amplitude's hosted MCP server as a dedicated Amplitude user.

### Nothing opens after clicking Sign in with Amplitude

The button opens a separate sign-in window, and a browser's pop-up blocker can stop it. Permit pop-ups for claude.ai, return to the connect form, and click **Sign in with Amplitude** again.

### Your organization signs in at app.eu.amplitude.com

This address means Amplitude keeps your organization's data in its EU data center. The sign-in route talks to the MCP server for Amplitude's US data center, so it is the wrong route for you. Set up the connector with the API key route instead, which takes a project API key and a secret key and works for both US and EU hosting.

### The sign-in worked, but Claude says Amplitude denied a request

A completed sign-in doesn't give Claude more than the account itself has. Open Amplitude and review two things for the dedicated user: the role it holds and the projects it has access to. Keep the role as limited as the channels' needs allow when you adjust it.

### Claude doesn't use Amplitude in a thread that was already running

Threads started after the connector is on pick it up without any prompting. An existing thread behaves differently: name Amplitude in your message, for example by asking Claude to use Amplitude to pull the retention numbers. This holds for the API key route as well as for sign-in.